Owen, a contractor on a client's Windows machine, has PowerShell 7 installed, yet background sessions fail in his older Claude Code with this message:

```text
Couldn't start the session — EUNKNOWN: unknown error, uv_spawn
```

The wording dates the problem. Before v2.1.212, Claude Code used only Windows PowerShell 5.1 to start the background service, which hosts background sessions. Any machine where Group Policy blocked PowerShell 5.1 failed this way, even with PowerShell 7 installed.

The fix is to upgrade Claude Code to v2.1.212 or later. If Owen has to stay on the earlier version, he can open a separate terminal first and run:

```bash
claude daemon run
```

He then starts the background session again. That command runs the background service in the terminal's foreground, so the service lasts only as long as that terminal stays open.